A film-festival scheduling bot needs a spot where its own code can look at what Claude just said and adjust things before anything else goes out.

In the Claude SDK tool runner (beta), which drives the tool-calling loop for you, that spot is the loop body. Each iteration goes in order: the runner sends a Messages API request with its current state, yields the response message to you, and waits while your body runs. There you can read the message and optionally change the runner's state.

When the body returns, the runner checks whether message history was modified. If it was, the automatic append is skipped and your state is used unchanged. If it was not, the runner appends the assistant message and tool results and continues, or exits when the message holds no tool calls.